Why not hand-pick which messages go into a summary? On the Claude API, whatever remains in the conversation afterward must pick up at the very point where the summarized messages end. Reusing the `messages` array of a previously sent request, unchanged, is how that boundary is respected: the turns appended since that request follow it immediately. This is the rule for building a request under on-demand compaction, the beta `compact-2026-09-04` activated by `"compaction": {"type": "summarize"}`.